List Session Resources is a beta endpoint of the Claude API that returns the resources belonging to one Managed Agents session. It uses the HTTP method GET and the following path:

```
GET /v1/sessions/{session_id}/resources
```

The call reads the resources of the session named in the path and sends them back as a list. In the documented example response, those resources include a file and a GitHub repository.